# Questions and answers about `files.json` in Artifact version archives

When Anthropic's Compliance API returns a Code Artifact version as a ZIP archive (from `GET /v1/compliance/apps/code/artifacts/{artifact_id}/versions/{version_id}` with `multi_file_format=zip`), the archive includes an index named `files.json`.

**Which fields does the index include?** It includes `artifact_id`, `version_id`, `title`, `created_at`, `files` and `omitted_files`. The two IDs repeat the values in the request.

**Why does `title` sometimes look like an ID?** When no title is kept for the version, the field holds that version's ID.

**Can `created_at` be null?** Yes. It normally gives the time the version was published, in RFC 3339 format and UTC, and it is null when that time is not known.

**What is known about a file that was left out?** Its entry in `omitted_files` gives `original_path`, `sha256`, `size_bytes` and `mime_type`.

**Why would a file be left out?** Some Artifacts are made from an Artifact type, which is an Artifact that holds files shared by everything made from it. The app that displays every Slides deck is an example. Those shared files can be omitted in two cases: the type is owned by an organization other than the Artifact's, as Anthropic's built-in types are, or the type has access rules that the API does not recognize. Any other file that the version points to in another Artifact can also be omitted.

**How large can the lists get?** Counted together, `files` and `omitted_files` name at most 21,000 files, and none is over 32 MiB. The 1 GiB limit applies to the sum of `size_bytes` for the entries in `files`.